Last sprint, three tweaks to a bank-branch appointment bot landed together. The bill dropped, and nobody can say which tweak caused it. The `hillclimb` command in the Claude API skill avoids that confusion through a strict loop. Each round it proposes one change and runs the full evaluation set. It keeps the change only if the number moved and the mechanism it predicted appears in the usage data. After three consecutive rounds bring nothing, it stops and confirms the winner on fresh runs.

In Anthropic's September 6, 2026, search on tau2-bench retail, setting Claude Opus 5's effort to `low` was kept, and the status line read in part:

```
mechanism confirmed (output tokens -34% with calls flat)
```

The confirmation stage matters: one prompt edit kept at 79.8% on two runs scored 74.3% on three fresh ones.